**Tracing an environment's scope from account to organization**

To see whether an environment's visibility scope moved from `"account"` to `"organization"`, or the other way, compare two fields in the Claude Compliance API activity feed (`GET /v1/compliance/activities`): `previous_scope` for the earlier value and `current_scope` for the later one. A third value, `"unspecified"`, is possible, and either field may be missing or null. The pair sits on the `Visibility` object, the entry with `type` `visibility` in an `environment_updated` activity's `updates` array.